`/cold-start-interview`, the setup skill of the litigation-legal plugin in Anthropic's claude-for-legal repository, asks in-house teams three things about legal holds: the template they use, their issuance protocol and their refresh cadence. Claude also invites the user to share the hold template itself as a seed document to read. The answers feed the plugin's `/legal-hold` skill, which issues, refreshes and releases holds using the house template.